From the office, a grant-proposal drafting tool finishes its longest documents. From a partner nonprofit's network, the same jobs sometimes end with no reply at all. The tool asks Claude for a large amount of output and waits for the whole message in one piece.

That pattern leaves the connection idle while the text is produced. Some networks might drop idle connections after a certain period, and the request can then fail or time out without receiving a response from Anthropic. With the Anthropic Python SDK, avoid a large `max_tokens` value (the cap on output length) unless the request streams, and consider the streaming Messages API for longer-running requests.

```python
from anthropic import Anthropic

client = Anthropic()

stream = client.messages.create(
    max_tokens=16000,
    messages=[{"role": "user", "content": "Draft the full proposal narrative."}],
    model="claude-opus-5-6",
    stream=True,
)
```

A started stream has its own default limit: it fails after 5 minutes with no data.